**Q: "What If the Detective Built This": where does its evidence come from?**

From the user's own records. The Claude marketplace listing for the plugin, which is credited to Lex, describes "the evidence chain rebuilt from your own records." Suppose a partner reports that signups jumped, while the activity records you keep show nothing of the kind. By the listing's description, the plugin reconstructs the chain of evidence out of the records you hold, with the aim of finding out what actually happened before anyone acts on the partner's claim.